Where a policy allows no Opus 4.6, Claude Desktop users may find that the app starts on Sonnet 5.5. This followed from the Claude Code 2.1.332 release of November 25, 2026, in which Sonnet 5.5 took the second position that Sonnet 4.5 had held. The list that was reordered in this way was the built-in model list of the Claude apps gateway.